`IMeetingAICompanionController` is the main AI Companion controller in the Zoom Meeting SDK for Windows. According to the partner-built Zoom plugin in Anthropic's knowledge-work-plugins repository, it provides the global AI Companion controls, such as turning all AI features on or off. An app obtains it from the meeting service, an `IMeetingService`, with a single getter:

```cpp
IMeetingAICompanionController* aiCtrl = meetingService->GetMeetingAICompanionController();
```